An identifier like `req_011CSHoEeqs5C35K2UUqR7Fy` appears as `request_id` in a Claude API error response. Go SDK callers reach a failed call's request ID through the typed error: once `errors.As(err, &apierr)` succeeds for an `*anthropic.Error`, the ID is `apierr.RequestID`, sitting next to the HTTP status in `apierr.StatusCode`.

```go
switch apierr.StatusCode {
case 404, 429:
    // handled separately
default:
    fmt.Println(apierr.RequestID)
}
```